# Leadership of the MCP Governance Working Group

The Governance Working Group (WG) of the Model Context Protocol (MCP) project stewards MCP's governance processes and community values. Its charter names one Lead, Sarah Novotny (Independent, contract Anthropic; GitHub @sarahnovotny), who holds the seat on an interim basis. Her term lasts no more than one year, counted from the charter approval date recorded in the charter's Changelog. David Soria Parra (@dsp-ant) sponsors the group.

Three events open a Lead seat: the interim term ends, a Lead steps down, or the WG agrees to add a seat. Any WG Member can then stand, either by self-nomination or by being nominated by another WG Member. A candidate has to satisfy the Lead requirements set out in the Working and Interest Groups documentation. The group's leadership also has to retain sponsorship from at least two Core Maintainers or from one Lead Maintainer.

Selection happens in two stages. The WG first reaches consensus through the standard decision-making process, which is lazy consensus with a formal vote as the fallback. Core Maintainers then ratify the result as a charter amendment. That second stage exists because the Leadership table is itself part of the charter, so changing a name in it amends the charter.

An org-diversity invariant limits the outcome: no single organisation may hold more than 2 Lead seats. The WG enforces this cap when it selects a Lead and maintains it throughout each term. If two sitting Leads already come from one company, a third candidate from that company cannot be selected for an added seat.